The manager of a bicycle shop, Devon, is planning his spring order. He wants to know what has been selling, what is still on the shelves, and whether the details of his repeat buyers are up to date. The shop runs on Square, and he wonders how much of this Claude could reach.

The Square plugin in the Claude marketplace addresses all three questions. According to its listing, the plugin gives access to Square's commerce platform for five kinds of work: viewing transaction data, managing customer profiles, tracking inventory, processing payments, and analyzing sales patterns.

Devon's needs line up with three of these. Sales pattern analysis covers what has been selling, inventory tracking covers what is in stock, and customer profile management covers his repeat buyers. He can add the plugin with the "Add to Claude" link at claude.com/marketplace/plugins/square.